**Q: I've been treating `scopes_supported` as the full catalogue of my MCP server's permissions, so it lists everything. Is that the intent?**

It is meant to be smaller. In Model Context Protocol (MCP) authorization for HTTP transports (specification version 2026-07-28), the `scopes_supported` field of the Protected Resource Metadata document is intended to represent the minimal set of scopes necessary for basic functionality. Additional scopes are requested incrementally through the step-up authorization flow, where a client re-authorizes after a scope challenge. The size of the list has a practical effect: when the initial 401 response has no `scope` parameter in its `WWW-Authenticate` header, clients SHOULD request all the scopes in `scopes_supported`.